A Connector Request Block is an object in the beta Connectors API of the Claude API, which Claude Enterprise organizations alone can use. It prevents the members of an organization from asking for a single directory connector in claude.ai. The block carries no ID of its own. It is identified by `directory_connector.id`, the ID of the directory listing that it blocks.